The `thinking` field should be left out of requests to Claude Opus 5.5 (`claude-opus-5-5`). Thinking can't be disabled on this model, and both of these forms return a 400 error:

```
thinking: {"type": "disabled"}
thinking: {"type": "enabled", ...}
```

Claude Opus 5.5 uses always-on adaptive thinking. To control how deeply it thinks, use the effort parameter.